**Getting only Claude's generated text from a Bedrock call**

When you just want the words Claude produced on Amazon Bedrock, the full response holds more than you need, since it comes with plenty of metadata. The text is nested a few levels down: under `output` is the `message`, its `content` is a list, and item `0` has the `text`. With `response` holding the result of boto3's `client.converse(...)` call in Python, the expression is:

```python
response["output"]["message"]["content"][0]["text"]
```